**Q: New here. I read that Claude checks whether earlier parts of the conversation changed when thinking is preserved. Do updates from an async tool count as changes?**

They don't. You're describing the prefix check in preserved thinking, which is supported with async tools on the Claude Messages API. A running result (sent while the call is in progress) and a late result (delivered afterward) are both new content at the end of the conversation, so they pass the check.

What can fail it is an edit, such as adding the wait tool entry midway or changing a result that comes before a response with a thinking block. The outcome of a failed prefix check depends on the model, so look it up for the one you use.